**Q: Everything on my Mac comes from Homebrew, and a coworker prefers compiling Go tools himself. Can we each install the Anthropic `ant` CLI our own way?**

Both routes are available. On macOS, Homebrew installs `ant`, the command-line tool for the Claude API, from Anthropic's tap:

```sh
brew install anthropics/tap/ant
```

Your coworker can build from source, provided that his Go toolchain is version 1.26.11 or later:

```sh
go install github.com/anthropics/anthropic-cli/v2/cmd/ant@latest
```

Note the `/v2/` segment in that path, and copy the command exactly. These two methods are alternatives to the shell install script at `https://platform.claude.com/install/ant.sh`, which covers Linux, WSL and macOS.